Packing everything an agent already knows into its first prompt spends context, which is a finite resource. The alternative is to keep that knowledge outside the window and let the agent fetch only the relevant pieces when it needs them. This pattern is called just-in-time retrieval. On the Claude API it is put into practice by the memory tool, type `memory_20250818`, where the agent reads saved notes from the `/memories` directory on demand.